Informed decision making is the use that Anthropic's plugin-dev command-development skill assigns to a Claude Code slash command that collects information before asking for analysis. The frontmatter sets `allowed-tools: Bash(git:*), Read`. The body supplies two kinds of material first, the output of a git command through the bash execution syntax and files through @ references, and only then gives the `Analyze...` instruction:

```markdown
Context: !`git status`
Files: @file1 @file2
```

This template appears in `simple-commands.md` as Pattern 7, Context Gathering.